After setting up a plugin in Claude Code, a site reliability engineer named Tomás looks through `~/.claude/settings.json`. The endpoint address he entered is there, but the token he typed into the same dialog is missing, and he suspects that it was never saved.

Claude Code splits the answers from a plugin's `userConfig` configuration dialog into two places. Non-sensitive answers go to the `pluginConfigs` key in user settings. Sensitive options stay out of `pluginConfigs` and are stored separately:

- On macOS, they go to the Keychain. If the Keychain rejects the write, Claude Code falls back to `~/.claude/.credentials.json`.
- On platforms without a supported keychain, they go to `~/.claude/.credentials.json`.

If the plugin treats the token as a sensitive option, Tomás should expect it in one of those two locations, depending on his platform.